A dashboard that shows how a Claude Enterprise organization currently fares on most of its security controls can run on a Compliance Access Key with `read:compliance_org_data` alone, and it will see the attestations included in the response. Attributing an attestation to a person needs more: with `read:compliance_user_data` on the same key, the Compliance API supplies a user ID where the endpoint returns one. The Compliance API calls this set of results the organization's Security posture.